# Troubleshooting: brokered sign-in fails on a Mac

**Applies to:** Claude Desktop on 3P on macOS, configured to sign in to Microsoft Entra ID through the OS identity broker (the operating system's own Microsoft sign-in component).

**Symptom:** An inference sign-in shows an error that names the browser flow as the alternative, while a managed MCP server on the same Mac opens the system browser.

**Cause:** Both behaviors occur when the broker is unavailable. The Foundry, gateway, Amazon Bedrock and Workforce Identity flows report that error by default and do not switch to a browser or device code. Managed MCP servers do fall back to the browser. Whereas Windows 10 and later include their broker, Web Account Manager, macOS gets one from Intune Company Portal combined with the Microsoft Enterprise SSO plug-in, so the Mac has to be prepared.

**Device checks**

1. Confirm that Intune Company Portal is installed.
2. Confirm that your MDM (device management system) has deployed an Extensible SSO configuration profile of type Redirect that points at the Microsoft Enterprise SSO plug-in. Without this profile the broker is unavailable.
3. Confirm that the Mac is enrolled in an MDM and registered in Entra ID.

**If the broker is present and sign-in still fails**

- Open the Entra ID app registration. Under **Authentication**, the **Mobile and desktop applications** platform must list `msauth.com.anthropic.claudefordesktop://auth`. The string is fixed and takes no client ID.
- Where a Conditional Access policy requires a compliant device, check that Intune marks the Mac compliant as the policy requires. A Mac managed by an MDM other than Intune needs the partner device-compliance integration, which reports compliance to Intune and Entra.